A print shop's order desk lets Claude submit jobs to the production queue through a Go service. The developer's first loop runs any tool call that it finds in a reply, and she worries that a half-written job could reach the press.

The Claude Go SDK's manual tool loop answers this with the response's stop reason, the field that says why Claude stopped. Only `tool_use` is a safe signal to execute: under any other reason, a tool call in that response may have been cut off. The loop handles `pause_turn` first (a server-side tool hit its iteration limit, so the history is re-sent), then leaves before touching any tool:

```go
if resp.StopReason != anthropic.StopReasonToolUse {
    break
}
```

Code that walks the tool calls sits below this check, so it only sees calls from a `tool_use` stop.